**What Claude Approvals is used for**

Claude Approvals lets a team set how many people have to approve a change in a GitHub repository, with more on risky changes and fewer on routine ones. Its policy file can, for example, require two people for billing code, and one person for test fixtures once Code Review passes. Code Review is another Claude Ship agent that can review pull requests automatically. Approvals is a pull request check in public beta for Team and Enterprise plans.